Diego switched on the protection that keeps Claude's shell commands inside his project folder, yet a command wrote a file elsewhere on his disk without complaint. He wants to know whether the protection is working at all.

Claude Code gives him two ways to check on Bash sandboxing, the feature that limits where Claude's shell commands write and which hosts they reach. If the `/sandbox` command displays nothing but the **Dependencies** tab, or if `/status` lists `Sandbox not running`, the sandbox failed to start. Either sign is enough. In that state Claude's shell commands can run unsandboxed, even though sandboxing is turned on. Diego reads the reason for the failure that `/sandbox` or `/status` shows, fixes it, and then restarts Claude Code.